Devon is building a chart that groups, by destination application, the times colleagues asked Claude to copy an artifact into another tool. He needs to know which fields his parser can rely on.

He is working with the `claude_artifact_partner_send_requested` activity from the Compliance API endpoint `GET /v1/compliance/activities`. It records a member using "Send to" on an artifact to ask Claude for a copy in a partner application, a third-party application listed in Claude's connector directory. Both `claude_artifact_id` and `partner_mcp_directory_server_id` are non-optional strings on this activity, so both are always there to group by.

`partner_mcp_directory_server_id` is the tagged ID of the partner's MCP directory listing, which is the listing's public ID. The value is whatever the member's Claude app reported, and it is not independently verified, so Devon should label that chart axis as app-reported. Some requests may not be recorded at all.